**Q: What options sit under `client_tool_results` and `server_tool_results` in the Anthropic Terraform provider's agent data source? Same shape or different?**

Same shape. In the `anthropic_beta_agent` data source of the Anthropic Terraform provider (`anthropics/anthropic`, in public beta), which reads a Managed Agents agent, both blocks describe which tool results contribute URLs that the web_fetch tool may fetch. Each has four nested attributes: `all`, `except`, `none` and `only`. The full paths are:

```
tools.agent_toolset_20260401.configs.web_fetch.url_sources.client_tool_results
tools.agent_toolset_20260401.configs.web_fetch.url_sources.server_tool_results
```

Both blocks are read-only, so the data source reports them and does not accept them as inputs. Because the provider is beta software, breaking changes may require updates to your configuration.